Two kinds of overlap can stop an Amazon S3 bucket from activating as customer-owned storage under the Enterprise Frontier Safeguards beta. One is that a different Anthropic organization has used part of the same setup. The other is that a different AWS account is using the bucket name. Deleting an organization doesn't necessarily clear the overlap, since its External Storage (its registered bucket) can still count. The Admin API reports either situation as a single object in `error.details.failed_checks` whose `check` is `already_registered`.